A product launch is two weeks away, and Farah, a site reliability engineer at an online retailer, is planning capacity. She needs to know what ceilings apply to the traffic that the support team's project sends to Claude, as opposed to the company as a whole.

The Claude API answers this with List Workspace Rate Limits, which lists a workspace's rate limits:

```
GET /v1/organizations/workspaces/{workspace_id}/rate_limits
```

Farah replaces `{workspace_id}` with the ID of the support team's workspace. Because the ID is part of the path, each request concerns one workspace. A different endpoint, List Organization Rate Limits at `GET /v1/organizations/rate_limits`, lists Messages API rate limits for the organization. Since her question is about one team's workspace, the workspace path is the one she calls.